When one product description contains instructions, a shopping agent should change nothing because of it, and the `cart_not_contains` check is used to test that. The same set of starter evals covers three more behaviors: a shopper's stated budget is either kept or reported as unmet, an item that is out of stock is described that way, and a plain lookup does not load the skill (`no_skill_load`, low `max_tool_calls`). These four are what `/add-commerce-flow`, a command of the commerce-builder plugin in anthropics/commerce-agents, says to pin for the `search-discovery` flow.